Steps 40 and 41 of the `validate-plugins` action in anthropics/claude-plugins-community look at changed plugin folders inside the repository. Step 40, cli-local, runs `claude plugin validate` on each in-repo plugin folder that the PR touched. Step 41, aux-files, JSON-parses three files in those folders: `.mcp.json`, `.lsp.json` and `hooks/hooks.json`. The parse check exists because the runtime always probes these files, and a malformed one causes a crash.